**Projects in Claude**

A Project in Claude is a place for one ongoing piece of work. It holds the files Claude should always have on hand, plus a few lines of instruction such as the brand voice, the format, or things never to forget. Every conversation inside the Project starts already knowing those files and instructions. A Project is the right choice for someone who keeps re-uploading the same files or re-explaining the same rules.